A marina's berth-reservation assistant needs Claude to query an MCP server inside the marina's Kubernetes cluster. The only developer has never registered the cluster's OIDC issuer with anything and would rather paste in credentials by hand than start now.

MCP tunnels on Claude Platform, in research preview, allow that. The Anthropic Helm chart recommends programmatic access through Workload Identity Federation, but it also supports a manual path for teams that would rather skip federation:

```yaml
setup:
  enabled: false
```

With this value the chart makes no API calls. The setup component, which would otherwise fetch the tunnel token and register a CA, does not run. The chart also has no cert-renew CronJob in this mode. The developer creates the tunnel in the Claude Console, gets its token there, generates the CA and server certificate, registers the CA, and signs a fresh server certificate at renewal time.